Diego tests four MCP (Model Context Protocol) servers every week and keeps their launch commands in a notes file, pasting each one into the terminal as needed. He would like a list that the MCP Inspector remembers and that he can change in the browser.

The catalog covers this. It is the Inspector's own writable server list, meant for a personal working set of servers, and it is editable in the web UI. By default it is `~/.mcp-inspector/mcp.json`, or the path in the `MCP_CATALOG_PATH` environment variable. To keep a list elsewhere, Diego passes `--catalog <path>`:

```bash
mcp-inspector --catalog ./my-servers.json
```

He does not have to create the file beforehand, because a missing catalog is created and seeded. `--catalog` cannot be combined with `--config`, the read-only alternative, or with a server named directly on the command line.